Vision availability on Claude Platform describes where Claude accepts images as input, and it varies along three lines: which image source types work, which size limits apply, and which APIs are supported. Model coverage is not one of those lines, since every platform lists all Claude models. Amazon Bedrock, for instance, is base64-only, and Microsoft Foundry lists the Messages API without Claude Managed Agents, yet neither excludes any model from vision.